**I've tested social content for years, and I assume the experiment skill in Social Posts Skills - Automations.app sticks to changing one thing at a time. Is that how it's set up?**

That is right. The Claude marketplace listing for the plugin says social-editorial-experiment designs a practical organic social content experiment with one controllable editorial variable. Two further elements belong to the design. One is what the listing calls an "outcome contract," and the other is a set of honest interpretation limits, meaning limits on what the results can be taken to show. The skill's described job is designing the experiment.